**Q: What actually goes wrong with prompt cache keep-alive requests in practice?**

A keep-alive request resends the unchanged prefix with `max_tokens: 0` every 4 minutes so that the 5-minute cache stays warm. Anthropic's tests with 45-minute pauses lost such requests in two ways.

The first was rate limiting. On Claude Fable 5.1, sessions that sent each keep-alive request a single time lost some to rate-limit refusals. The second was timeouts. On Claude Fable 5.2, the test client gave up after 30 seconds and made no second attempt.

For Claude Fable 5.1, the keep-alive cost that Anthropic reported for this schedule is the mean of six other sessions, which sent any refused keep-alive request again within two seconds.